**When my hook blocks a Bash command in Claude Code, does Claude find out why, or does the call just vanish?**

Claude is told why. When a `PreToolUse` hook on Bash blocks a command by exiting 2, Claude Code hands the script's stderr to Claude as the tool's error. Suppose a script called `no-rm.sh` blocks `rm` like this:

```bash
echo "Blocked: rm commands are not allowed" >&2
exit 2
```

Claude then receives this error:

```text
PreToolUse:Bash hook error: [${CLAUDE_PROJECT_DIR}/.claude/hooks/no-rm.sh]: Blocked: rm commands are not allowed
```

The line names the event and tool, shows the hook's script path in brackets, and ends with the text the script sent to stderr.